Halfway through a lesson, a piano-practice coach built on Claude Sonnet 5.6 rewrites its system prompt to reflect the student's new skill level. The next request, which carries Claude's earlier `thinking` blocks (the reasoning it returned with past replies), fails with a 400:

```
messages.N.content.M: Invalid `signature` in `thinking` block. The block is bound to a different conversation. Remove the block, or set `thinking.block_binding.prefix_mismatch_behavior` to "drop_block".
```

This is the Claude API's preserved-thinking check, also called the history-editing check, which applies to every account on Claude Sonnet 5.6. The message means that one of three things changed after that thinking block was produced: the system prompt, the tool list, or an earlier message. In this app the rewritten system prompt is the cause, so the developer should look at what the code changes between turns rather than at the newest message.